The Renewal Watcher agent in anthropics/claude-for-legal never sends Slack messages itself. Its report-writing worker, `alert-writer`, emits a `handoff_request`, and the orchestrator routes that request to a Slack send worker. The channel is read from the **House style → Renewal alerts** field of the team's playbook configuration. That field must be set before the first scheduled run, or the handoff will dead-letter.